A parent booking summer camp through Claude in Chrome worries that Claude might pay for a session or hand over a child's details without a word. Claude in Chrome still asks the user before certain irreversible or costly actions, and Anthropic gives making a purchase and sharing personal data as examples. That confirmation sits alongside a separate check that, under the "automatically approve" setting, reviews consequential actions against the original request and blocks mismatches. Anthropic says these measures meaningfully reduce the risk of Claude being misdirected but cannot eliminate it. The parent can expect to be asked before a purchase goes through, and should understand that the protection lowers the risk without removing it.